If something goes wrong while a health insurance payer's prior authorization request is being processed, the user should get an error message that is clear and actionable, plus options for what to do next. Data quality is meant to be checked at every step, and calls to MCP connectors (the NPI, ICD-10 and CMS Coverage lookup tools) should run in parallel wherever that is possible. Those four positive instructions are given to Claude by `prior-auth-review-skill`, the Prior Authorization Review Skill in the anthropics/healthcare repository.